**Q: When I hand a brand-new Bedrock session its first events, am I right that the only kind defined for that is a user message?**

You are right. In the beta Claude Managed Agents API for Amazon Bedrock, `BetaManagedAgentsBedrockSessionInitialEventParams` describes an event sent to the `session` immediately after it is created, and it is defined as a single type:

```
BetaManagedAgentsBedrockSessionInitialEventParams = BetaManagedAgentsBedrockUserMessageEventParams
```

An initial event therefore takes the form of user message event parameters, with no alternative types listed. A Create Session request (POST `/anthropic/v1/sessions`) can include such events in `initial_events`.